**Q: An unlink returned 503 this morning, and the customer has since linked to our app again. How do I finish the cleanup without cutting off the new link?**

Use revocation requests. In Linked billing (part of the Claude Platform OAuth beta), a `503` from `POST /v1/user_profiles/{id}/unlink` means that only some connections might have ended. Send a revocation request to `auth.claude.com`, with your app's client authentication, for every `connection_id` you had stored before the failed call. That works at any time, ends what's left, and doesn't touch a connection the customer made since.

Repeating the unlink within a day also works, but it would end the new connection too. The status check, `GET /v1/user_profiles/{id}`, is simpler: retry its `503` with backoff.